The documentation team at a small software firm now wants Claude to edit `acme/docs`, which it has so far only been allowed to read. Jorge, who manages the setup, planned two calls: one to drop the old access and one to add the new.

One call is enough. Update Bundle Repositories, an endpoint of the beta Claude Tag API, replaces the GitHub repositories that a Bundle grants Claude write access (`repositories`) or read-only access (`read_only_repositories`) to. To move a repository from one list to the other, a single request carries both lists. If the Bundle grants write access to `acme/api` and read-only access to `acme/docs` alone, Jorge posts this to `/v1/organizations/claude_tag/bundles/{bundle_id}/repositories`:

```json
{
  "read_only_repositories": [],
  "repositories": ["acme/api", "acme/docs"]
}
```

The same rule covers the opposite direction, from write access down to read-only. Each list is a whole replacement, so `acme/api` has to stay in it.